`ToolError` in the Anthropic Python SDK accepts a simple string as its message. Inside a function decorated with `@beta_tool`, the decorator that defines a Python function as a tool for Claude, this form suits a failed input check:

```py
from anthropic.lib.tools import ToolError

if not is_valid_url(url):
    raise ToolError(f"Invalid URL: {url}")
```

The check `is_valid_url` belongs to the application. When it fails, the string is reported back to the model as the tool's error. A list of content blocks is the other accepted form, useful when the error should include something like an image.